**My approved customer also serves Claude to their clients. Is all of it ZDR?**

*Question:* One of our end customers was approved by Anthropic for zero data retention. Their staff use our Claude-powered product, and they also serve Claude to their own customers through it. Can I send everything to the ZDR workspace?

*Answer:* Only part of it. When an approved end customer serves Claude to customers of their own, zero data retention (ZDR) covers just the end customer's internal use. Send the staff's internal requests through your workspace with ZDR, and keep the other requests in your workspace with 30-day retention. That split holds even though the user profile's data retention exemption status is `active`. A request through the wrong workspace returns no error, so your routing has to make the distinction.